**Design note: why MCP servers do not prompt clients for `offline_access`**

*Context.* The Model Context Protocol (MCP) bases authorization on OAuth 2.1, while many production deployments rely on Authorization Servers that also implement OpenID Connect (OIDC). Refresh token handling is a key point where the two diverge, because OIDC offers the `offline_access` scope as an explicit request for a refresh token.

*Problem.* Proposal SEP-2207 (created 2026-02-04) found that Authorization Servers processing an authorization code grant could treat clients differently when issuing refresh tokens. The variation was most pronounced for clients that left `refresh_token` out of their grant types or did not request `offline_access`. Without shared guidance, the proposal warned, implementations could fail in either direction: users forced to re-authenticate often, or refresh tokens handed to clients that lack secure storage for them.

*The tempting fix.* An MCP server could name `offline_access` in the `scope` attribute of the `WWW-Authenticate` header on its 401 response, so that clients would request it along with the resource's other scopes.

*Why SEP-2207 did not require that.* Under OAuth 2.1 Section 5.3.1, that attribute states the scope an access token needs in order to reach the requested resource. `offline_access` states something else, namely that a client would like long-lived access. Listing it would imply that the resource requires refresh tokens, which it never would, so the header would be semantically incorrect.

*Result.* The request for `offline_access` comes from the client and goes to the Authorization Server, which retains discretion over whether to issue a refresh token. The MCP server's header carries the scopes that the resource itself requires.

*Status.* SEP-2207 is Final and preserved as a record of the accepted design. Authoritative requirements are in the current MCP specification and its changelog.